A developer on an internal tools team is reading through what a Claude presentation add-on offers. He has seen the slide-level tools, but his question is different: which ones are named for the presentation's data, and is there one for batch updates or for validation?

In the Zoho Show plugin's Claude marketplace listing, three tools carry the word Data after the shared `createSdkPresentation` prefix:

```
createSdkPresentationDataBatchUpdate
createSdkPresentationDataUpdate
createSdkPresentationDataValidate
```

The names answer him directly: two are update tools, one of them a batch version, and the third is a validate tool. This Data group is separate from the Zoho Show plugin's Anchoring group and from its Slide tools for media, charts, tables and text.